A Claude data export covers saved monthly recaps whether or not the Reflect page in Settings currently displays them. Memory is one example. The recap, Claude's summary of how you've been using it on a Free, Pro, Max, or Ultra plan, appears only while memory is on. Switching memory off hides stored recaps without deleting them, so they still show up in the export. Deleted recaps, and recaps replaced by a newer one for the same months, remain excluded.